The Defender Advantage Fund and open-source security

Some of the world's most widely used programs run on open-source software. Anthropic points out that such projects are often maintained by volunteers or nonprofit foundations, who may not have the resources or personnel to defend them comprehensively against attack. This was Anthropic's rationale for the Defender Advantage Fund, abbreviated 0xDAF, which it launched on August 21, 2026.

The fund builds on work done through Project Glasswing, Anthropic's program for organizations securing critical software. Under Glasswing, open-source security organizations received $4M in direct donations from Anthropic, and the open-source security foundations in the program received credits. Anthropic also assisted with scanning and patching widely used projects and gave support to coordinated efforts to fix vulnerabilities, Akrites and Gold Eagle among them.

0xDAF is denominated in Claude credits: $35 million worth, for organizations that help open-source maintainers secure their software. Anthropic named three areas of focus for grants. The first is immediate repair, meaning patches for live vulnerabilities in widely used projects. The second is automation of scanning and patching, done in ways that other projects can replicate. The third is help for projects pursuing more ambitious security approaches, ones that leave them resistant to whole classes of attack.

Anthropic chose to begin with a small number of larger pilot grants so that it could learn what works and what scales best. The launch announcement did not name the first grantees, and Anthropic said it would share details on initial recipients in the coming weeks.